Claude Duet (research preview) can get things done in the apps that a person connects to it. It is built to check with the person before important actions, such as sending an email or making a purchase. It won't always ask first, however: one example is when it runs a task that the person has scheduled. A person can limit Claude Duet by turning off a connector's tools in their connector settings.